Someone who wants Claude to reach the campaigns and contacts kept in their Brevo account can link the two through a plugin in the Claude marketplace. The entry sums up its three jobs in one line: "Analyze campaigns, know your audience and create drafts". That plugin is named Brevo, and its page, which carries an "Add to Claude" button, is at claude.com/marketplace/plugins/brevo.